An identifier, a name, metadata, an object type and three time-related values make up the sample success body for a vault lookup in Claude Managed Agents (beta). The stored credentials themselves are absent from that sample. By field name, the 200 example shows `id`, `display_name`, `metadata`, `type`, `created_at`, `updated_at` and `archived_at`. It belongs to the Claude API endpoint Retrieve a Vault, which is called as `GET /v1/vaults/{vault_id}`.